Whenever a customer submits a form on a bike-repair shop's scheduling vendor, the vendor calls the shop's server, and the owner's developer wants that call to kick off a Claude Managed Agents session that drafts a quote. She goes looking for the format Anthropic expects for such inbound triggers.

There is none. Managed Agents webhooks travel in one direction, from Anthropic to you, and they report on session and vault state. A third-party webhook that triggers a session is ordinary application code on your side, with no Anthropic-specific wire format. A GitHub push handler that calls `sessions.create()` is the same kind of thing.

So her route for the scheduling vendor reads the vendor's request and calls `sessions.create()`. If she also wants to hear when that session goes idle, that is where a Managed Agents webhook applies: an endpoint registered in the Console and subscribed to `session.status_idled`.